**Comparing credentials for Zoom OAuth apps and Zoom SDK apps**

The Zoom plugin, a partner-built Claude plugin in Anthropic's knowledge-work-plugins GitHub repository, includes a reference on the Zoom App Marketplace developer portal. The reference separates credentials by kind of app: OAuth apps get one pair and SDK apps get another.

| | OAuth apps | SDK apps |
|---|---|---|
| First credential | Client ID | SDK Key |
| Its role | Public identifier | Used in the JWT payload |
| Second credential | Client Secret | SDK Secret |
| Its handling | Keep secret, server-side only | Used to sign the JWT, keep secret |

JWT stands for JSON Web Token, a signed token with a payload of data. For an SDK app, the reference assigns the two credentials to the two parts of that job, with the SDK Key going in the payload and the SDK Secret producing the signature.

Each pair contains one value that has to stay secret. The reference's wording differs slightly between them. It says that the SDK Secret must be kept secret, and for the Client Secret it adds that the value is for server-side use only. The Client ID, by contrast, is described as public.

Both pairs are listed under App Credentials, the first of four app configuration sections in the portal. The remaining three are Scopes, Feature and Activation. Scopes configures OAuth permissions. Feature is where the Meeting SDK, the Video SDK and Webhooks are enabled. Activation is the section that makes the app installable.